**Q: The Sentry triage quickstart ignores `claude-lock.json`, so I figure I should leave it out of version control in my own project too?**

No, the quickstart advises the opposite for your own project: commit it. In the Sentry triage quickstart for Claude Managed Agents (`managed-agents/sentry` in anthropics/claude-quickstarts), `ant apply` creates the agent, the environment and the vault, then records their IDs in `claude-lock.json`. The scheduling script `deploy.py` reads that file. The quickstart repository ignores `claude-lock.json` for a reason particular to a shared example, which is that every reader creates their own resources. In a project of your own, the file belongs in the repository.